**Q: A batch I submitted from our "staging" workspace isn't in "production." Did something break?**

Nothing broke; that is how a Claude Console organization works. Workspaces are the divisions inside the organization, and every request to Claude runs in a single one of them. Whatever files and batches a request creates stay in the workspace where that request ran.

Your batch came from a request in staging, so staging is where it lives. The same rule applies to files and to any workspace, including the default workspace that every organization has. If you want a batch or file to exist in production, create it with a request that runs in the production workspace.